At a small ferry terminal, a help kiosk sends the Claude Messages API a long timetable and fares guide with every passenger question. Questions come in bursts before each sailing, about 25 minutes apart, and the first question of each burst is slower and dearer than the rest.

The kiosk uses prompt caching, which lets the API resume from a prompt prefix it has already processed. A cache entry lasts 5 minutes by default, so the entry expires between sailings. Whenever caching behaves unexpectedly, compare request timestamps and check that each follow-up call arrives within the cache lifetime.

If 5 minutes is too short, Anthropic offers a 1-hour cache duration at additional cost. It suits prompts used less often than every 5 minutes but more often than hourly. A prompt sent more often than every 5 minutes should stay on the default, which keeps refreshing at no additional charge.